Two choices have stalled Ines, who is making a Google Cloud encryption key for her Claude-based voice-order kiosk. She has to pick where the key lives and how it is protected, and she worries that Claude will reject the wrong answer.

For customer-managed encryption keys (CMEK) with Google Cloud KMS, the arrangement in which Anthropic uses a key the customer created, any Cloud KMS location is accepted. Latency is lowest in `us-east5` or `us-central1`. For the protection level, Anthropic strongly recommends HSM, and software protection is also possible.

```bash
gcloud kms keys create <your-key-name> \
  --project=<your-project-id> \
  --location=us-central1 \
  --keyring=<your-keyring-name> \
  --purpose=encryption \
  --protection-level=hsm \
  --labels=anthropic-org-<ORGANIZATION_UUID>=true
```

This gcloud CLI command follows both recommendations, with `<ORGANIZATION_UUID>` standing for her Anthropic organization ID in lowercase. Omitting `--protection-level=hsm` gives software protection.